The code execution tool in the Claude API runs Claude's code in an isolated container on Anthropic's infrastructure. That container has 1 CPU, 5 GiB of RAM and 5 GiB of disk. Its Python version is 3.11, and data science libraries are installed in advance, so Claude can use them without any setup by the developer.